TreppMCP, Trepp's commercial real estate and structured finance connector on the Claude marketplace, is meant to change what an AI's answers rest on. Trepp claims that an AI using it does not approximate but responds with "sourced, institutional-grade facts and reasoning." Those facts and that reasoning are grounded, Trepp says, in datasets that Trepp independently sources and maintains.